**Scanning one pull request or one commit for vulnerabilities**

Reviewing a single piece of Git history with the Claude Security plugin takes a shell step followed by a Claude Code step. To scan an open pull request of yours, check out its branch in the shell, for example `git checkout feature-auth`, and afterward enter `/claude-security scan my branch` at the Claude Code prompt. A single commit follows the same order: run `git checkout abc1234` in the shell, then ask with `/claude-security scan commit abc1234`. In both cases the checkout comes first.